A cloud architect at an airline pays different prices for the same Claude model in two Amazon Bedrock regions. He tried to find a region field in the rate settings of the company's Claude apps gateway and found none.

Rates in the gateway are keyed by upstream, a named destination for inference listed under `upstreams` in `gateway.yaml`. A row in `pricing.overrides` replaces list price for one model on one upstream, and its `upstream` field must be set to an `upstreams[].name` value.

For per-region rates, he gives each region its own named upstream, for example `bedrock-eu` for Europe and another name for the second region. He then writes one override row per upstream, each naming the same model with that region's rates in USD per million tokens.